**I heard there's more than one way to get Claude through a Google Cloud project. What are the options, and who actually runs the thing?**

There are two offerings, and the operator is what separates them. With Claude Models on Google Cloud (Anthropic managed), Anthropic runs the Claude API, and you reach it through your Google Cloud project. With Claude Models on Google Cloud (Google managed), Google runs the Claude models as a part of Google Cloud's Agent Platform. The label in parentheses tells you who the operator is. That choice carries through to practical details such as the request format, the SDK client you create and the party that manages your rate limits. Either way, you sign in with Google Cloud credentials, and the charges land on your Google Cloud bill.